`cma-onprem-db`, `cma-onprem-upstream`, and `cma-onprem-server` are the Kubernetes Secret names in a self-hosted Claude Managed Agents deployment first installed on 0.15.0 or earlier with `earlierNames: true` in the server values file. The first holds the database password and the second holds the inference provider's credential. The third holds the server API key and encryption key. Their current-name equivalents, in order, are `cma-server-db`, `cma-server-upstream`, and `cma-server-keys`.